**Questions and Answers: Goony's Capabilities and Tools**

**What is Goony?**
Goony is a plugin in the Claude marketplace that works as a weekly planner. Classes, deadlines, gym sessions, shifts and plans with friends are all arranged from within a chat with Claude.

**Can it say what to work on at a given moment?**
Its marketplace listing says that it can. When a user asks "what should I do now?", Goony draws the answer from that user's real calendar.

**What happens when the week doesn't go as planned?**
The listing states that Goony re-plans the rest of the week once the user reports a change. Its two sample messages are "I skipped the gym" and "the pset took an extra hour."

**How many tools does the plugin provide, and what are they called?**
Goony has 14 tools. Grouped here by the pattern of their names, they are:

- Two begin with `add_`: `add_fixed_events` and `add_tasks`.
- Three begin with `get_`: `get_changes`, `get_context` and `get_plan`.
- Two begin with `update_`: `update_settings` and `update_task`.
- Three end in `_block`: `explain_block`, `move_block` and `pin_block`.
- Four follow none of those patterns: `complete`, `find_items`, `list_tasks` and `manage_categories`.

**How is it installed?**
Goony's page in the Claude marketplace carries an "Add to Claude" button.